Left unconfigured, the Code Modernization plugin's live progress pane (early access) follows the first system it finds under `analysis/`, falling back to `legacy/`, and tracks whichever way of modernizing the commands are using on it. Choosing another system takes a name made of letters, digits, `-` and `_` in the `system` option. Pinning one way of working, whether `transform`, `uplift` or `reimagine`, replaces the default `auto` in the `track` option.